Lena tests her expense tool in two different Model Context Protocol (MCP) client apps. In one, the form opens with the suggested category filled in. In the other, the same field is blank, and she suspects a bug in her server.

Her server may be fine. The form comes from elicitation, the MCP feature that lets a tool request information on demand, and the suggestion travels in a schema's optional `default` field. SEP-1034 (created 2025-07-22, Final) sets two expectations for clients. Those that support defaults SHOULD pre-populate form fields with them. Those that don't support defaults MAY ignore the `default` field entirely.

A blank field in the second app is therefore permitted behavior for a client without default support, and Lena cannot count on every client displaying her value. The current MCP specification is authoritative for anything changed after finalization.